**Choosing how to hand an uploaded file to Claude**

Uploading to the Claude Files API yields a `file_id`. How you present that ID depends on the product you are calling. Every Claude model supports the Files API.

**Before the upload: is the name valid?** A name that is empty or longer than 255 characters is refused with a 400 error, and so is one containing `/`, `\`, `<`, `>`, `:`, `"`, `|`, `?`, `*` or a Unicode character in the 0–31 range. Paths such as `reports/q3.pdf` and timestamps such as `12:30` therefore need renaming first.

**Calling the Messages API?** Put the `file_id` in a `document`, `image` or `container_upload` block. Let the file's type pick the block, since a mismatch returns a 400 error; an image file sent in a `document` block is the typical case.

**Running a Managed Agents session?** Two choices exist:

- *The agent should find the file in its sandbox.* Mount it as a session resource. It is placed under `/mnt/session/uploads` and is read-only.
- *The file is part of what the user is saying.* Refer to its `file_id` in an `image` or `document` block inside a `user.message` event.

Note the difference in block types: Messages requests have three, while a `user.message` event has two, with mounting as the way to place a file in the sandbox.

**Got "File `<file_id>` not found."?** This 404 `not_found_error`, which arrives with a `request_id`, has two possible meanings. Either no file has that ID, or the file exists and you have no access to it. Verify the ID, then confirm that your API key can reach the workspace where the file was uploaded.